A legal team that wants a new response template can have Claude help build one in six steps. The work starts with defining the use case and identifying the required elements, continues with defining variables and drafting the template, and ends with defining escalation triggers and adding metadata. These steps form the Template Creation Guide in the legal-response skill (`/legal-response`) of Anthropic's Legal Productivity Plugin, which offers this help when no templates are configured for an inquiry type.